"Prompt engineering techniques" is the third module in the Claude Academy course "Claude with Google Cloud's Vertex AI". After an opening lesson titled Prompt engineering, it devotes one lesson each to four techniques: being clear and direct, being specific, structuring with XML tags, and providing examples. The module finishes with a quiz on prompt engineering techniques.